A game studio's admin needs to adjust two Claude options for an entire Slack space: change one, and let the other fall back to whatever is set above it. She worries about overwriting the rest or ending up half-applied. Update Slack Workspace, a Claude Tag endpoint in Anthropic's beta Organization API, changes the settings that a workspace stores:

```
POST /v1/organizations/claude_tag/slack_workspaces/{id}
```

It works as a partial update. Settings she leaves out of the request keep their current values. For the option that should fall back, she sends null, which clears it so that the workspace inherits it. A half-applied result cannot come from a refused value: if any value in the request is refused, no setting in that request is stored.